**`continueOnBlock` for `PostToolUse` hooks in Claude Code**

`continueOnBlock` was a hook config option added for the `PostToolUse` event in Claude Code 2.1.139 (May 11, 2026). When it was set to `true`, the reason that the hook gave for a rejection was fed back to Claude, and the turn continued. The option was introduced specifically for `PostToolUse` hooks.